Felix prefers to keep his hands on the keyboard. After he highlights some text inside Claude Code, he wants a single keystroke to make the highlight go away. He spends much of his day in the agents view and wants the same key to work there too.

Claude Code's keybindings connect keys to named actions, and version 2.1.234 (August 17, 2026) added an action for this purpose:

```
selection:clear
```

Binding a key to `selection:clear` lets that key clear an in-app text selection, meaning text selected within Claude Code itself. The action also works in the agents view, which covers both places Felix cares about. He picks a key he likes, binds it to the action, and checks with `claude --version` that he has 2.1.234 or later.